A product designer turned coder writes "custom video ui for meeting" while planning an events app, and the routing result comes back with cautions attached. He wants to know what they mean.

The cautions come from `validateDecision` in the example `zoom-general` router of the partner-built Zoom plugin, in Anthropic's knowledge-work-plugins repository. It emits a warning when meeting embed, custom meeting UI or custom video intent does not match the chosen primary skill.

His phrase shows both custom meeting UI and custom video intent, which also triggers this warning: "meeting UI intent and custom video intent both detected; prefer Meeting SDK Component View unless the user explicitly wants a non-meeting session". Had he mixed REST with meeting embed or custom video, he would see "mixed SDK + REST intent; keep SDK as primary and use REST only for resource workflows". Conflicting signals produce warnings and do not fail the routing.